**Handing a Console-made EFS profile to engineering**

*I'm the admin who clicked through the Claude Console, and we had no approved profile before. I chose No for end users with Enterprise Frontier Safeguards selected. What do I tell the developers about the result?*

Give them three pieces of information. First, your No answer with Enterprise Frontier Safeguards (EFS) selected created or selected the user profile for the whole application, and that profile is marked as non-promptable. Second, its ID is on the Console's **User profiles** page, where you can copy it. The developers will send that ID in the `anthropic-user-profile-id` header on every request through the workspace with EFS on.

Third, the profile still needs Anthropic's approval, so tell them that you're waiting on it.